**Setting `requiredMinimumVersion`, alone or in a range**

`requiredMinimumVersion` goes in Claude Code's `managed-settings.json` and blocks startup below the version it names. This example stops any version under 2.1.285:

```json
{
  "requiredMinimumVersion": "2.1.285"
}
```

On its own the key sets only a floor. Pairing it with `requiredMaximumVersion`, which names the newest version allowed to start, enforces a range. Both keys require Claude Code v2.1.163 or later.